### A "you seem to be offline" message in a Go CLI

**Question.** Hi all! I'm building a little command-line tool on the Anthropic Go SDK. With Wi-Fi off, my `*anthropic.Error` branch never runs. What should I match so I can print something friendly?

**Answer.** Look for `*url.Error`. The `*anthropic.Error` type describes errors that come from the Claude API, and a request that couldn't connect got no API response at all. Add a second `errors.As` check:

```go
var apierr *anthropic.Error
var urlErr *url.Error
switch {
case errors.As(err, &apierr):
	fmt.Println("API returned status", apierr.StatusCode)
case errors.As(err, &urlErr):
	fmt.Println("could not reach the API:", urlErr)
default:
	fmt.Println(err)
}
```

The `*url.Error` might wrap a `*net.OpError`. That wrapping isn't guaranteed, so test for `*net.OpError` with its own `errors.As` call before relying on it.